**Briefing: accounts payable errors that surface late**

**Subject.** The file gotchas.md is reference material for ap-processor, the accounts payable (AP) skill in Anthropic's Small Business plugin. It sits at small-business/skills/ap-processor/reference/gotchas.md in the anthropics/knowledge-work-plugins repository on GitHub. It covers eight ways to pay a bill twice, pay the wrong bill, or quietly wreck the books, and each entry pairs a reason with a bad example and a good one. This briefing covers three errors that are easy to miss when they happen.

**Overpayment that nobody reports.** The file ranks duplicate payment as AP's most expensive failure and describes it as quiet, since vendors rarely call to say they were overpaid. The typical sequence starts with an emailed PDF invoice entered as a bill. The same invoice's line on the vendor statement is later entered as a second bill because its reference differs, and both are paid.

**Vendor records that multiply.** Creating a fresh vendor for each branch number or formatting variant of a name fragments the history that makes future account coding automatic. It also makes the AP aging report, which tracks unpaid bills by age, wrong. Claude is told to fuzzy-match the name against existing vendors, propose the match, and add a record only once the owner confirms the vendor is genuinely new.

**Exclusions that go unmentioned.** The file's bad example presents a clean payment run of 11 bills and says nothing about 3 that were held. Those vendors are still waiting, so silence turns a careful exclusion into a late payment. The skill has Claude list every held bill with its reason, such as a mismatch between quantity billed and received, a missing receiving record, or an unreadable total. Claude also states whether any are late and which need the vendor.